**Design note: what cache diagnostics stores and where it runs**

Cache diagnostics is a feature of Claude's Messages API that explains prompt cache misses by comparing one request with a previous one. Making that comparison requires keeping something from the earlier request, and this note describes what that is.

*Stored data.* The API keeps a fingerprint made up solely of cryptographic hashes and estimates of token counts. Anthropic does not save the raw text of your prompts or of Claude's outputs for this feature. Each fingerprint is filed under the `id` of the response, is scoped to your organization and workspace, and serves no purpose other than the comparison.

*Opt-in.* Storage happens only for requests that contain the `diagnostics` object. A request without it leaves no fingerprint behind.

*Lifetime.* A fingerprint lapses after a short period. The practical effect is that `previous_message_id`, the field naming the response to compare against, should refer to a recent request. Design comparisons around turns that are close in time.

*Data-handling status.* The feature is eligible for zero data retention (ZDR) with a qualification: the briefly held fingerprint exists so the next request can be compared, and restrictions apply to Covered Models. It is not HIPAA eligible. These statuses concern the endpoint `/v1/messages` when it is called with `diagnostics`.

*Availability.*

| Surface | Cache diagnostics |
| --- | --- |
| Messages API on the Claude API | Available, all models |
| Messages API on Claude Models on Google Cloud (Anthropic managed) | Available, all models |
| Managed Agents | Not available |